So that results can be joined to another table of designs, the binder sequence goes in the first column, and each design occupies a single row. Controls share the file as additional rows, told apart by a `role` column whose values are:

```
design / positive_control / scramble / decoy
```

Every reported quantity gets its own column under a self-explanatory header that carries units, such as `monomer_rmsd_A`, `net_charge_pH7.4`, `af2ig_ipae_mean` or `homodimer_iptm`. This layout describes the per-design CSV specified by the binder-gauntlet dossier template in the anthropics/life-sciences repository.